Two kinds of authentication failure look different in Claude Tag. A failing credential for a connected service appears as a tool error within Claude's reply. A failure of Claude's own request at an authentication check leads Claude to post the message "I hit an authentication error and couldn't finish this turn". An admin diagnosing a connector can use the form of the error to tell which of the two has occurred.